**Tines Agents and workflow-building time**

The Agents feature in Tines, which runs on Claude Sonnet, can reduce the time spent building workflows, according to Stephen O'Brien, who leads Tines' Product team. His explanation was that the AI "can do the plumbing on the fly when running." He cited one case study in which a 120-step workflow was converted to a single-step agent with comparable results, and said this corresponds to a 100x time-to-value improvement.